The `nonce` attribute appears twice on a `<session-context nonce="...">` block: once on the opening tag and again on the closing tag. The block holds a session's instructions and context in Claude Tag and new projects experience transcripts, which Claude Enterprise organizations obtain from the Compliance API. Its usual position is the start of the first `user` message, and sometimes the message contains nothing else.